**Seconds old and already unavailable**

An agent's reply hits `max_tokens` in the middle of a tool call, and the next request, sent moments later, can fail with a 404. Timing is not the cause here: the Claude Messages API may not have stored that turn, which can also happen when a fallback model wrote it. A similar failure can occur when the new messages bring something the held conversation can't accept, for instance an image where there had been none. In each case the message thread (beta) reports the error code `thread_not_found`.